**Q: Polyglot shop here. What's the count-tokens call in each Claude SDK for sizing advisor input?**

Token counting reports only the executor model's first-iteration input when a request uses the advisor tool (beta). To roughly estimate what the consulted advisor model will read, pass the same messages with `model` set to the advisor model, for example `claude-opus-5-6`. The call differs by language:

| Language or interface | Call |
| --- | --- |
| Python | `client.beta.messages.count_tokens()` |
| TypeScript | `client.beta.messages.countTokens()` |
| Go, C# | `client.Beta.Messages.CountTokens()` |
| Java | `client.beta().messages().countTokens()` |
| PHP | `$client->beta->messages->countTokens()` |
| Rust | `client.beta().messages().count_tokens()` |
| CLI | `ant beta:messages count-tokens` |
| HTTP (curl) | `POST /v1/messages/count_tokens` |

Python and Rust use the snake_case name, Go and C# capitalize each part, and Java and Rust reach `beta()` and `messages()` through method calls.